**Claim construction check in the `/claim-chart` skill**

A patent claim chart depends on what the claim's words mean, so the `/claim-chart` skill in Anthropic's litigation-legal plugin (GitHub repository anthropics/claude-for-legal) places a claim construction check before any mapping. In Step 2 of the patent workflow, the skill tells Claude to flag five kinds of terms that are open to dispute.

The first kind is coined terms and terms that the patent's specification defines. The second is terms with prosecution history, meaning amendments, arguments or disavowals, which the skill links to *Phillips v. AWH Corp.*, 415 F.3d 1303 (Fed. Cir. 2005) and to *Festo* estoppel. Functional language such as "configured to", "adapted to" and "operable to" forms the third kind. Relative terms such as "substantially" and "about" are the fourth, and they carry definiteness risk under *Nautilus, Inc. v. Biosig Instruments, Inc.*, 572 U.S. 898 (2014). The fifth is computer-implemented terms, which raise Alice / §101 exposure for invalidity.

A flag alone does not finish the step. For every flagged term, Claude is to state the construction or constructions under which the mapping works and those under which it fails. A Markman order, the court's ruling on claim construction, is applied if one exists. While briefing is underway, the chart is built under each side's proposed construction.

The results feed the mapping labels. Six labels serve both infringement and invalidity charts, and two of them record construction disputes: `literal-construction-dependent` (literal under one construction, failing under another) and `construction-dependent` (the result turns on how a disputed term is construed). The other four are `literal` (the claim language reads on the accused feature or prior-art disclosure), `partial` (some of the element is present), `not-found` (the element is not present) and `needs-evidence` (the available material does not tell).